**Q: I run an account team and our monthly client reviews eat whole afternoons. Someone told me Impel got theirs down to about half an hour with Claude. True?**

Yes, that matches what Anthropic's Impel customer story reports. Account teams at Impel, which sells AI solutions to automotive dealers and OEMs, now build a monthly business review for a dealer in about 30 minutes. Account reps used to assemble every review by hand, spending 3 to 4 hours on each one. Claude now drafts each brief straight from Impel's data in Snowflake and surfaces the moments worth spotlighting. The story's headline figure for this change is 85% less prep time per dealer business review.